A missing `read:compliance_user_data` scope produces a 403 `permission_error` on the Claude Compliance API endpoints for chats, messages, files, artifacts, projects, sessions, organization users, user preferences and group members. Two causes are common. A Compliance Access Key (`sk-ant-api01-...`) may have been created without the scope. Alternatively, the request used a Console Admin API key (`sk-ant-admin01-...`), which can't hold the scope when it is created on the Admin keys page of the Claude Console.